**"Browser connection limit reached" in the MCP Inspector**

The **Browser connection limit reached** warning in the MCP Inspector web client means that open Inspector tabs have used up the browser's pool of six HTTP/1.1 connections per host. In that state the browser queues requests instead of failing them. The tab that detects the condition opens Active Sessions, the list of every session the backend holds, and shows the warning there. It cannot operate properly until another Inspector tab is closed. Once the queued request completes, the warning clears.